**Can you unhide the sign-in button the moment the app is Active?**

Answer that question before bundling connectors with your sign-in-with-Claude OAuth app's review (beta). Anthropic can enable the **Continue with Claude** dialog box immediately upon approving the app, so the button must be visible to everyone when the status reaches **Active**. If you can commit to that, test every connector, then pick no more than 10 whose servers use this app's client ID; they're submitted directly after the app. The picker, which the Claude Console might show at publish time, is **Include your connectors**.